**Q: One of our agents has a vault credential it must never touch again. We're about to restore the self-hosted Claude Managed Agents database and will re-pause it a few minutes later. Is that gap a risk?**

It is. Unfinished turns can restart as soon as the servers start on the restored database, and they bring their model calls and MCP calls with them. That can happen before you have paused the agent again, even while you keep sandboxes from starting.

When an agent must not use a vault credential even for those few minutes, revoke it before the restore at the service that issued it. For a token belonging to a third-party MCP service, that means revoking it with that third party.